Better output quality and easier maintenance are the two benefits that Owen Morgan, CTO of the education company Dolly, attributed to splitting up complex tasks. "We break complex tasks into focused steps, each handled by a separate Claude prompt," he said. Model inference for those prompts runs on Amazon Bedrock, and the stages are managed by a custom workflow that Dolly built on Amazon Web Services (AWS) Step Functions.